Ensuring that a Claude skill meets all requirements before it is zipped is built into the skill-creator packaging process. One check looks at the format and required fields of the YAML frontmatter, the metadata block in SKILL.md. Another examines naming conventions and directory structure. A third assesses the completeness and quality of the description, and a fourth covers file organization and resource references. The skill-creator guide, part of the plugin-dev plugin in anthropics/claude-plugins-official, says these checks run automatically and ahead of packaging when `package_skill.py` is invoked:

```bash
scripts/package_skill.py <path/to/skill-folder>
```